What a buyer needs and what a supplier can offer are kept apart in a supplier quote request. Before any supplier responds, the package gives the first article date the buyer requires and the production schedule the part must meet, while the supplier's lead time is requested separately in the Step 6 bid structure. Open demand and planning data provide the dates when they are available. If neither exists, the dates are asked for directly and described as supplied, not sourced. Anthropic's Claude for Manufacturing plugin places this in Step 3 of its `supplier-quote-request` skill.